# Worked example: following a WebSocket feed with Claude Code's Monitor tool

A developer's deployment service publishes events over a WebSocket, and she wants Claude to report them as they come in. Claude's usual method for a Monitor watch is a small background script whose output lines it receives one by one. Because this server already pushes events, Claude can connect to the socket directly and needs no polling script.

She types:

```text
Connect to wss://deploys.example.com/events and report each message.
```

The URL qualifies: it begins with `wss://` (`ws://` is also accepted), is pure ASCII, and contains neither whitespace nor embedded credentials.

She has no `Monitor` allow rule, so Claude Code asks her before the connection opens. The prompt gives no way to skip future prompts for this host. Had she been in auto mode, the classifier would have made the decision in her place, unless an ask rule applied.

Once connected, the traffic is handled like this:

| What the socket does | What Claude gets |
| :- | :- |
| Sends a text message of four lines | One event |
| Sends a binary message | A placeholder such as `[binary frame, 512 bytes]` |
| Sends a message over 1 MiB | The watch ends |
| Closes | The watch ends, with the close code |

Because of the 1 MiB limit, she should subscribe to a filtered feed if the service offers one.

Her rollout outlasts the watch's deadline, which defaults to 5 minutes and can't exceed 30, or 10 in a single-prompt `-p` run. The watch ends and Claude gets a single notice, so it can start the watch again to follow the rest of the rollout.